**Granting a role everything without toggling each feature**

Switching on chat, Cowork, Claude Code, and web search one by one isn't the only way to build a custom role in a Claude Enterprise organization. One choice can cover the whole list, and the deciding question is whether beta and research preview features should be included. If they should, pick "All capabilities." To grant only the features that have reached general availability, pick "All generally available." Both choices belong to Capability access, on the role editor's Capabilities tab.